A developer maintains a coding agent that fixes bugs in a game studio's repository. One model does everything, and he wonders whether splitting the job between two models would save money.

Anthropic measured a second model in two shapes, the advisor pattern and the orchestrator pattern. Its webinar "Building on the Claude Platform" walks through both: https://www.anthropic.com/webinars/building-on-the-claude-platform-claude-fable-5-and-model-orchestration-patterns.

In the orchestrator shape, one model delegates work to subagents. On Anthropic's internal coding benchmark in Claude Managed Agents, Claude Opus 5.5 at `medium` effort with Claude Haiku 5.5 subagents at `medium` and no added prompt cost 30% less than Claude Opus 5.5 alone at `medium`. It passed 3.3 percentage points fewer attempts, with part of the loss tied to the evaluation's own rules.

Multimodel levers are narrower than prompt caching and trade cost against intelligence. He should turn on caching first, then watch the walkthrough and test on his own tasks.